**Can I tag my self-hosted Claude Managed Agents images `latest`? Also, which images do I need for Kubernetes?**

Use the release's version as the tag, because both Helm charts expect it. The version is the part of the release archive's name after the `v`. There are three images, all of which you build and push yourself from the archive's top directory. Set `PLATFORM` to your nodes' architecture and substitute your own registry and version:

```bash
REGISTRY=us-docker.pkg.dev/my-project/cma
TAG=1.2.3
PLATFORM=linux/amd64

docker buildx build --platform "$PLATFORM" -f kubernetes/server/Dockerfile -t "$REGISTRY/cma-server-image:$TAG" --push .
docker buildx build --platform "$PLATFORM" -f kubernetes/dispatcher/Dockerfile -t "$REGISTRY/cma-dispatcher:$TAG" --push .
docker buildx build --platform "$PLATFORM" -t "$REGISTRY/cma-sandbox:$TAG" --push kubernetes/sandbox
```

The server and dispatcher builds name a Dockerfile with `-f`, whereas `cma-sandbox` uses `kubernetes/sandbox` as its build context.